Your sign-in request is the call your authorization server directs to `auth.claude.com` to learn who a person is during sign-up from a connector, a part of the signing in with Claude beta. When it comes back with `access_denied`, retain the authorization request that Claude sent you and display your login page, including a way to cancel. The error redirect to Claude happens if the person cancels. At that point, send the browser to the `redirect_uri` from Claude's request, with Claude's `state` and `error=access_denied`.